How do you cancel a job when the server that would run it is switched off? A print shop's developer faces this mid-restore. A multi-step agent job was submitting poster orders when the backup was taken, those orders have since shipped, and starting the server just to stop the job looks risky.

In self-hosted Claude Managed Agents, the server resumes every dynamic workflow run that was open at backup time, so a run can repeat its actions. This concerns backups taken on 0.20.0 or later; earlier ones skip the step.

`cma-server sched` lists and ends runs while no server is running. The documentation in the new release's archive shows how to use it. After swapping the databases and before starting the old server, the developer lists the runs and ends the poster-order run, along with any other that must not continue.